The Taplio plugin for Claude, a plugin for running a LinkedIn account by conversation, includes five media tools:

```
attach_media_from_url
create_media_upload_url
upload_media
list_media
pick_media
```

Taplio's listing says that Claude attaches the user's images or video to drafts and that media stays in the chat, where Claude opens a panel with the user's existing library or a drop zone for a new file.